To help Claude carry the most challenging tasks from start to finish, Anthropic announced a new Claude Code capability on May 28, 2026. The company named it dynamic workflows. Its release status appears in a short notice added to the announcement, which reads: "Update: Dynamic workflows are now generally available."